Before a logistics company's developers install any add-on, Marcus, their tooling administrator, wants to know whether anyone has confirmed who made it and where it sits in the catalog. A developer has asked him about Swagger Contract Testing, a Claude marketplace plugin for PactFlow and Pact contract testing. The listing answers both questions. Its developer tier is Verified, and the marketplace explains the label this way: "Verified plugins come from developers whose identity Anthropic has verified." The statement concerns the developer's identity. The plugin is filed under three categories: Engineering, APIs and Code. Marcus can therefore record that Swagger Contract Testing comes from a developer whose identity Anthropic has verified and note those three categories in his inventory.